**Q: Deployment workflow got interrupted halfway. How should a Claude Code slash command pick it back up?**

Use the Workflow Recovery pattern from the advanced-workflows reference in the command-development skill of Anthropic's plugin-dev plugin. A resume command declares `allowed-tools: Read` and loads the `.local.md` state file in which the workflow recorded its progress. It shows when the workflow started, which environment it targets and the last step completed, then hands the decision to the user:

```markdown
State file: @.claude/plugin-name-workflow.local.md

**Workflow found:**
- Started: [timestamp]
- Environment: [env]
- Last completed: [step]

**Recovery options:**
1. Resume from last step
2. Restart from beginning
3. Abort and clean up

Which would you like? (1/2/3)
```

Three choices are on offer: continue from where it stopped, start over, or abort and clean up.